Memory store events are the only memory-related webhooks in Claude Managed Agents (beta), and there are three of them: `memory_store.created`, `memory_store.archived` and `memory_store.deleted`. The first fires when you create a store, and also when an Anthropic-operated process clones one of your existing stores. Nothing is emitted below the store level, so individual memories and memory versions produce no webhook events.